**There's no workspace anywhere in the AWS URL for review notices. How does the request say which workspace it's for?**

A header carries it. In the Claude Platform on AWS request for List Review Notices, the beta endpoint that lists Anthropic's compliance review notices to organizations, the workspace is named by `anthropic-workspace-id`:

```bash
-H "anthropic-workspace-id: $ANTHROPIC_AWS_WORKSPACE_ID"
```

`$ANTHROPIC_AWS_WORKSPACE_ID` is a shell variable that holds your workspace ID. The URL itself, `https://aws-external-anthropic.$AWS_REGION.api.aws/v1/compliance/review/notices`, contains only the region and the endpoint path. Of the three documented examples for this endpoint, the AWS one is the only one with this header. The `api.anthropic.com` example and the Google Cloud (Anthropic managed) example don't send `anthropic-workspace-id`.